**Testing PR Steward**

PR Steward, the Claude feature that pushes fixes to GitHub pull requests, is tested with a real pull request after setup. Open one from an account that has write access and that **Runs for**, the setting for whose pull requests PR Steward works on, covers. Then post this comment:

```text
@claude steward
```

The `claude-pr-steward-watching` label appears. A comment headed **Claude PR Steward** appears too, unless PR Steward was muted.